An identifier beginning with `slch_` names a channel or a parent channel in the Claude Tag schema of the Anthropic Terraform provider, a public beta. Within the reply mode attributes of the `anthropic_beta_claude_tag_slack_channel` resource, both kinds of value are held in a read-only string called `slack_channel_id`. The parent channel's identifier appears under `sources.reply_mode.slack_parent_channel`, and the channel's own identifier appears under `sources.reply_mode.slack_channel`.